`user.tool_confirmation` events must travel alone on a self-hosted Claude Managed Agents server. The event carries a client's confirmation of a tool call, and the server returns a `400` error when the same request also contains another confirmation, a message, or a tool result. Send one confirmation per request. Sessions with async tools are exempt from this limit.